**Scheduled deployments and the session event stream compared**

Scheduled deployments and the session event stream address different moments in an agent's use on Claude Managed Agents (beta). A scheduled deployment runs the agent on a recurring cron schedule, so it concerns when runs happen. The session event stream is for handling events and steering the agent while it runs. Events are the messages exchanged between the application and the agent, including user turns, tool results and status updates.